**Q: How is the target position written for `mouse_move` in the computer toolset of Claude's beta Messages API? Is the horizontal value first, and which edges is it measured from?**

The horizontal value is first. `BetaComputerMouseMoveInput`, the input of the `mouse_move` action, has a `coordinate` field that is an array of numbers in the form (x, y). The x value counts pixels from the left edge, and the y value counts pixels from the top edge.

The array must hold exactly two numbers, since `minItems` and `maxItems` are both 2. This example input points 300 pixels in from the left and 120 pixels down from the top:

```json
{ "coordinate": [300, 120] }
```